**Telling which open workflow runs are idle**

Knowing that a dynamic workflow run in Claude Managed Agents (beta) is open, meaning created and not yet ended, leaves a second question: is it idle? The answer comes from the most recent status event recorded for that run, if it has one. Read a "running" answer with care, since it can appear while no thread is working, and an interrupt-paused run might still carry it. To retrieve these events, list the session's events and extend `types[]` beyond the created and ended types with `workflow_run.status_running` and `workflow_run.status_idle`.